A junior backend developer pushes a small change and watches the build fail. He does not know whether the cause is a broken step or a failing test, and the raw output is long enough to discourage him.

With the CircleCI connector added to Claude, he has two ways to investigate. Claude can pull the failure logs for that specific build and help him understand what went wrong. It can also dig into the test results for a job, one unit of work within a CircleCI pipeline, to pinpoint which tests failed and why. The connector's tool list includes `get_job_logs` and `list_job_tests`. In practice he names the build or job in his message and asks Claude what broke.